**To be careful, I added `localhost` and `wiki.corp.internal` to `blocked_domains` on my Claude Managed Agents web tools. Now agent creation fails. Isn't blocking those harmless?**

The API doesn't accept those names in either list, whatever the intent. For the `web_search` and `web_fetch` tools, the format rules apply equally to `blocked_domains` and `allowed_domains`, and they reject `localhost` along with any host ending in `.localhost`, `.local`, `.internal`, `.localdomain` or `.invalid`. The 400 `invalid_request_error` names the list and the zero-based position of the bad entry.

Remove both names and resend. If that leaves the list empty, omit the field or send `null`, since empty lists are rejected as well. Keep in mind that these two tools run on Anthropic's servers, not in the agent's sandbox.